A negative score of 0.7, a neutral score of 0.2 and a positive score of 0.1 were what `claude-haiku-5-5` produced for a mixed customer comment in the Claude Cookbook recipe on extracting structured JSON with tool use (April 3, 2024). The comment called the product okay and the customer service terrible, and added "I probably won't buy from them again." The values arrived as `{"positive_score": 0.1, "negative_score": 0.7, "neutral_score": 0.2}`, the input of the Python-defined custom tool named `print_sentiment_scores`.